**Q: My company signs in through Entra ID, and connecting our MCP servers to it raised awkward questions about admin consent. Is that too vendor-flavored for the MCP community to discuss?**

Not at all. Enterprise identity integration is in scope for the Authorization Interest Group of the Model Context Protocol (MCP). The group gathers requirements and friction points that appear when MCP servers connect to enterprise identity providers (IdPs) such as Okta, Entra ID, Ping, and Keycloak. Single sign-on (SSO), tenant isolation, and admin consent flows are all named topics, so your questions fit. One limit applies: the group discusses patterns and does not give step-by-step setup walk-throughs for an individual IdP product.